The `positions` sub-field of the TRES GraphQL query `internalAccount` returns all historical snapshots, which can mean 3000+ entries per wallet. The `tres-asset-balance-validation` skill in the TRES Finance plugin for Claude Code tells Claude not to use it, warning that it will time out or exceed token limits. For DeFi positions the skill uses the dedicated `getStatelessWalletsPositions` query instead, which returns current positions only.